Months ago, a newsroom's tools editor, Gareth, gave a research agent a higher work level. Now an update is going out that does not mention that level at all, and he asks whether the agent will quietly fall back to its default.

For `anthropic_beta_bedrock_agent`, the Anthropic Terraform provider's resource for a Managed Agents agent on Amazon Bedrock, the setting in question is `model.effort`, which controls how hard Claude works on each inference call. An agent update that omits `effort` and sends the stored model ID keeps the stored level. That outcome carries two conditions: the update must send the same model ID that is already stored, for example `us.anthropic.claude-sonnet-5-5`, and the model must still accept that level. Gareth checks that his update leaves the model ID unchanged; if it does and the model still accepts the level, the stored effort stays.